Fast tools gain nothing from their speed if Claude called them alongside a slow one and every call is answered in the ordinary way. On the Messages API, a quick file read issued together with a lengthy build reaches Claude only after the build returns. To avoid that hold-up on a supported model like Claude Opus 4.8, the application answers the build call immediately and delivers its output later, using the feature known as async tools.